**Month-end close is coming up. What would the finance plugin in knowledge-work-plugins help with?**

Managing close is one of the tasks listed for the finance plugin in Anthropic's anthropics/knowledge-work-plugins repository. The full list is prepping journal entries, reconciling accounts, generating financial statements, analyzing variances, managing close and supporting audits. For reconciliation there is a slash command you trigger explicitly, `/finance:reconciliation`. The finance plugin's connectors, which link Claude to external tools through MCP servers, are Snowflake, Databricks, BigQuery, Slack and Microsoft 365.